An approval prompt is still open in one client when a second client allows the same Claude Managed Agents tool call. The open prompt ends, because the decision has been made. Likewise, an approval sent by a previous run of the process counts after a restart. Both behaviors come from the Python reference custom tool loop, which honors the first processed `user.tool_confirmation` from any sender. Any sender includes a script with an API key, a Claude API access token or a self-hosted worker's cloud credentials, which could self-approve.